Anthropic's deployment guide for the legal industry sorts its Claude use cases into four areas: in-house departments, transactional practice, litigation and disputes, and compliance and regulatory work. Anthropic put the guide together to help leaders chart their rollout of Claude and introduced it on May 15, 2026, in the article "Deploying Claude across the legal industry."